**Our logs show a 529 on an ordinary turn that only sends a compaction block back. Is the block corrupt? Also, some 400s have no code at all.**

A 529 `overloaded_error` whose `error.details.error_code` is `compaction_unavailable` signals a transient server problem. With on-demand compaction (Claude API beta `compact-2026-09-04`), it can occur while a block is being produced or while one you returned is being read. Retry the request.

Both a compaction request and a later request carrying the signed summary block can fail outright. For 400s, rely on the message, since most say what to remove or resend. Only some add an `error.details.error_code` beginning with `compaction_`. Parameter errors, for instance a field that can't be combined with `compaction`, have the message alone.